A primary teacher's pupils write their stories by hand in exercise books. He would like typed copies, but a transcription that silently corrects the spelling would hide exactly what he needs to see.

Dolly, a platform for UK teachers, handles this with Claude's vision features, which let the model read the handwriting. Handwritten work is common in most classrooms, so Dolly needed to support it. Co-founder and CTO Owen Morgan described the method in Anthropic's case study of Dolly: “We use Claude’s vision features to convert handwritten student work into digital text while preserving the original formatting, spelling errors, and grammar mistakes.”

The pupil's mistakes and layout therefore stay in the digital version. Morgan summed up the result: “Teachers get accurate digital copies of physical assignments.”